A Windows app built on the Zoom Meeting SDK learns that it must re-authenticate through `onZoomAuthIdentityExpired()`, according to the C++ listener template in the Zoom plugin from Anthropic's knowledge-work-plugins repository. Other account events have their own handlers: an expired Zoom identity arrives at `onZoomIdentityExpired()`, a logout at `onLogout()`, and a login result, with account info and a failure reason, at `onLoginReturnWithReason`. These four sit alongside `onAuthenticationReturn` in the `AuthServiceEventListener` class. The login handler is left for the developer to fill in:

```cpp
void AuthServiceEventListener::onLoginReturnWithReason(
    LOGINSTATUS ret, 
    IAccountInfo* info, 
    LoginFailReason reason) {
    // Handle login status
}
```